Struct field renames are one of the common breaking changes between versions of Zoom's Meeting SDK for Linux, according to the scenarios guide in the partner-built Zoom plugin (anthropics/knowledge-work-plugins). Its example changes only the capitalization of a field name:

```
withoutloginuserJoin → withoutLoginUserJoin
```

The older spelling is the one that the guide's join pattern uses, in `join_param.param.withoutloginuserJoin`. Two mitigations are given: guard the differing names with `#ifdef`, or update the code to the new name.